An interrupt arrives while a person is still deciding whether to approve a tool call, and it closes that call. A basic TypeScript client for Claude Managed Agents (beta), one that just iterates over `client.beta.sessions.events.stream(session.id)` and answers each custom tool call, runs the tool anyway once the person approves. The same client stops on a tool error or a failed send, and it has no handling for a lost stream or a restart. The pattern that covers every one of these gaps is the reference custom tool loop.